Who can see what happened inside a session on Claude Models on Google Cloud (Anthropic managed)? Holders of the predefined IAM role `roles/claude.viewer` can, because every session's complete event history is readable with that role. The access comes from `sessions.get`, one permission that authorizes reading a session together with its events, resources and threads. Streaming is covered by it as well, both `GET /v1/sessions/{session_id}/events/stream` for the session and `GET /v1/sessions/{session_id}/threads/{thread_id}/stream` for one thread.